The first result read from a Claude API Message Batch isn't necessarily the answer to the first request submitted, since results can come back in any order. Ruby code that pairs inputs and outputs by array position can therefore mismatch them. The dependable link in the Ruby SDK is the identifier set on each request, read back as `entry.custom_id`.

```ruby
client.messages.batches.results_streaming(batch.id).each do |entry|
  puts entry.result.type if entry.custom_id == "request-1"
end
```